**I mistyped a setting while adding Claude Tag to a new Slack channel over the API. Do I have to remove the channel and start from scratch?**

There's no need to remove it. The Claude Tag API (in beta, Claude Enterprise organizations only) has two errors for this case:

- `slack_channel_set_up_settings_refused` (`400`), with the message `settings.{setting}: {reason}`, where braces mark the parts that vary.
- `slack_channel_set_up_environment_not_found` (`404`), with the message `settings.environment_id: names no environment the organization can use`.

After either one, the channel stays set up with nothing stored, so the settings that you typed correctly weren't saved either. Correct the setting first. Then pick one of two routes: change the channel's settings, or send the setup request again.